Rosa runs a small catering business, and her week is a pile of unrelated text chores: a long supplier contract to boil down, a menu description to polish with a colleague, and a few questions about a booking script her nephew wrote. She assumed that an AI tool could only answer one-off questions, so she has been doing all of it by hand.

Claude, Anthropic's AI assistant for life and work, fits this mix. It is designed as a thinking partner and goes beyond what a simple chatbot does. Its conversational and text processing tasks include summarization, search, creative and collaborative writing, Q&A and coding. Rosa can ask Claude to summarize the contract, co-write the menu text and explain the script. Claude can both automate work, taking a task off her hands, and augment work that she keeps doing herself.